When the lifts close in April, a ski resort wants one end-of-season report on pass sales. All winter, it also wants a chat window where guests ask about rentals and lessons. The developer wonders whether both should be started the same way.

They should not, because Claude Managed Agents matches a session's kickoff to the job. The sales report is one checkable deliverable, the same category as an artifact, a PR or a dataset. Its default kickoff is an outcome: a rubric of explicit, independently gradeable criteria that the harness grades the work against and iterates on.

The guest chat takes a conversational kickoff. That choice applies when the job is interactive, as with a chat surface or human-in-the-loop steering, or when it answers a stream of questions or requests. Individual answers to guests get no outcome attached.